**One repository, several add-ons**

An agency developer named Lucía keeps three Claude plugins in a single GitHub repository: one for ad copy, one for campaign reports, and one for brand briefs. Each sits in its own folder. She expects to paste the repository address once and see all three listed.

The developer portal for Anthropic's directory, at claude.ai/directory/manage, treats each plugin folder as its own submission. A repository that holds several plugins needs one submission for each, so Lucía creates three. For each one she selects **Submit new** and **Plugin bundle**, enters the same repository, and sets **Plugin path** to the folder that holds that plugin's `.claude-plugin/plugin.json`.